Fetched bytes are what the Claude API compares when a conversation includes a file by URL on a Claude model with preserved thinking. Take a saved conversation resumed after the link to its attachment stopped working: a different address that serves the identical file leaves the earlier thinking valid, so the prefix check for changed history isn't tripped. This holds only while the content stays the same. In practice, it means you can issue a fresh signed URL whenever the old one expires.